**The `/usage` endpoint: what it returns and how it orders rows**

The Usage and Cost Analytics API (beta) on Claude Platform reports token counts by type at `GET /v1/organizations/analytics/usage`. Its `order_by` parameter takes one of five values: `total_tokens`, `output_tokens`, `uncached_input_tokens`, `requests`, or `time`. When the parameter is omitted, `total_tokens` applies, so the rows with the most tokens come first. Every request needs the `anthropic-beta: analytics-usage-cost-2026-08-24` header and an `anthropic-version` header, and the SDK and the `ant` CLI send both automatically.